**`predefined_agents` entries that reference an agent by ID**

A `predefined_agents` entry in a Claude Managed Agents (beta) `multiagent_20261001` block (not available on Amazon Bedrock) can reference a created agent in three ways, shown in Python:

```python
{"type": "agent", "id": agent.id}
{"type": "agent", "id": agent.id, "version": agent.version}
agent.id
```

The first has no `version`, so it is pinned to the referenced agent's latest version when the listing agent is created, or when an update sends the list. The second pins one specific version. The third, a bare ID string, is shorthand for the first.